A monthly Claude Enterprise spend total pulled on the first or second day of the following month may still change, because revisions remain possible for seven days after a month ends. Finance reports that need final numbers should run after that period. Fresh cost and usage figures usually show up in around four hours, though sometimes in as many as 24, while engagement data on users, skills, plugins and connectors trails by about a day and refreshes daily. These are the timing rules of the Claude Enterprise Analytics API.